Priya, an operations lead, is deciding whether to suggest a meeting-notes integration to her team, and she likes to know exactly what Claude would be able to call before she recommends anything.

The TwinMind connector for Claude provides four tools: `fetch`, `search`, `summary_search` and `todo_search`. TwinMind is an AI meeting memory app that captures and transcribes meetings, and these tools are how Claude reaches that material. Taken together, TwinMind's listing describes the connector as letting Claude search meeting notes and summaries, retrieve tasks and action items assigned to the user, and pull complete summaries and transcripts. Priya can pass the list of four names to her team as the full set of tools the connector exposes.